Deciding how much to spend on long-running agentic coding or knowledge work comes down to two tests run on your own tasks. Does quality hold at `low`? If so, use it. Does a higher level improve quality enough to justify the extra cost? If so, move up. On Claude Opus 5.6, which offers all five levels of the effort parameter for token spending, those tests start from `medium`, written explicitly in the request.